The leak response for a research preview MCP tunnel marked "This is a beta tunnel" in claude.ai has a final check after the tunnel is archived and Anthropic is notified. Follow the first case that applies, if any. If a private key, cluster or host could be exposed, use the compromised MCP tunnel procedure, which also covers an exposed Owner's account. Otherwise, if an Owner's account could be exposed, secure it and check each tunnel.